Once a Claude Managed Agents agent and environment both exist, putting them to work means opening a session that refers to each of them. The result carries an `id`, later used as `session_id` when sending events, and a `status`. Python code opens it through the beta method `client.beta.sessions.create`, here with `async_tools` set to the enabled type.

```python
agent_ref = {"type": "agent", "id": agent.id, "version": agent.version}

session = client.beta.sessions.create(
    agent=agent_ref,
    environment_id=environment.id,
    async_tools={"type": "enabled"},
)
session_id = session.id
status = session.status
```